A language-exchange startup wants its conversation partner to remember each learner's interests and weak spots between lessons. The developer needs a place for those notes and a way to tell the agent what the place is for.

In Claude Managed Agents that place is a memory store (beta), a collection of text documents that persists across sessions. Creating one takes a `name` and a `description`, written `Name` and `Description` in C# and Go. With the Python SDK:

```python
store = client.beta.memory_stores.create(
    name="Learner Profile",
    description="One learner's interests, goals and recurring mistakes.",
)
print(store.id)  # memstore_01Hx...
```

The description is more than a label for humans: it is passed to the agent and tells it what the store contains, so it deserves specific wording. The returned `id` (`ID` in C# and Go) starts with `memstore_`, and it is the value to pass when attaching the store to a session.